**Q: My MCP Inspector load run had lots of failed calls, yet it exited 0 and CI went green. Is that a bug? I expected errors to fail the command.**

That is the intended behavior. A completed MCP Inspector load run exits `0` whatever its error rate, because the summary is the result. To make failures affect the exit code, set a threshold such as `--load-max-error-rate 0.01`, which exits `10` when more than 1% of calls fail.

A missing tool is handled differently. The Inspector looks the tool up once before the clock starts, so a tool name that the server doesn't have exits `5` instead of producing a run that reports a 100% error rate.